**Type checker rejects my helper with a variable role (Anthropic Python SDK v2)**

Both roles are valid, so why is this flagged?

```python
def to_message(role: Literal["user", "assistant"], text: str) -> MessageParam:
    return {"role": role, "content": text}
```

**Answer:** In v2, `MessageParam` is a union with a separate type for each role. Your `role` variable might hold either of two values, so the dict fits no single member of that union. This affects type checking only. To satisfy the checker, branch on the role and build each dict with a fixed role:

```python
def to_message(role: Literal["user", "assistant"], text: str) -> MessageParam:
    if role == "user":
        return {"role": "user", "content": text}
    return {"role": "assistant", "content": text}
```